After an afternoon of deploying an Amazon S3 bucket, an engineer at a pet-sitting marketplace opens the workspace settings in the Claude Console and finds the option she needs marked **Ineligible**. She starts auditing her IAM roles.

An organization setting is worth checking first. The **Enterprise Frontier Safeguards** card might show **Ineligible** when the organization's policy requires Anthropic Human Review. Enterprise Frontier Safeguards (EFS, in beta) needs Anthropic Human Review off, so a policy that demands it stands in the way.

The fix is to ask an admin to change the policy so that it no longer requires Anthropic Human Review. A second requirement is independent of the policy: the organization needs Anthropic's approval to turn Anthropic Human Review off. If it lacks that, an Organization Admin accepts the terms, or asks the Anthropic account team when the terms aren't offered.